Dynamic filtering, in which Claude writes and runs code to filter search results before they enter context, extended a technique Anthropic was already using elsewhere. In its February 17, 2026 announcement, Anthropic said it had previously found the technique effective across other agentic workflows. It had also added tools such as code execution and programmatic tool calling to its API to support the approach natively. The release brought those same techniques to the web search and web fetch tools.